# Questions and Answers: StoreConnect Agent Skills

**What is StoreConnect Agent Skills?**
It is a plugin in the Claude marketplace, found at claude.com/marketplace/plugins/storeconnect-agent-skills. It supplies portable skills and specialist agents for three activities (building, reviewing and operating) on StoreConnect storefronts and point of sale (POS).

**How many skills, commands and agents does the listing show?**
Six skills, three commands and five agents are shown.

**What are the agents called?**
They are `sc-pos-developer`, `sc-salesforce-manager`, `sc-store-designer`, `sc-theme-developer` and `sc-theme-reviewer`.

**Which commands are there?**
The three are `/sc-auth`, `/sc-publish` and `/sc-theme-review`.

**Which skills are listed?**
In alphabetical order, the listing names `storeconnect-apex-integration`, `storeconnect-components`, `storeconnect-controllers`, `storeconnect-debug-performance`, `storeconnect-forms` and `storeconnect-liquid`.

**Do any of the listed skills address the Salesforce side of a storefront?**
Yes. The subject of `storeconnect-apex-integration` is customer-owned Apex and other Salesforce-side patterns around a StoreConnect storefront.

**Does that skill assume that Apex is always the answer?**
No. Deciding whether a requirement needs Apex is one of its topics, alongside working with supported records and automation.

**Are other skills mentioned?**
The command descriptions name three more to load. `/sc-auth` points to `storeconnect-platform`, `/sc-publish` points to `storeconnect-sync-deploy`, and `/sc-theme-review` points to `storeconnect-theme-review`.